**`OTEL_EXPORTER_OTLP_TRACES_*` variables in Claude Code**

Three variables adjust the OTLP (OpenTelemetry Protocol) connection for Claude Code's beta traces only. `OTEL_EXPORTER_OTLP_TRACES_PROTOCOL` takes `grpc`, `http/json` or `http/protobuf` and overrides `OTEL_EXPORTER_OTLP_PROTOCOL`. `OTEL_EXPORTER_OTLP_TRACES_ENDPOINT` overrides `OTEL_EXPORTER_OTLP_ENDPOINT`. `OTEL_EXPORTER_OTLP_TRACES_HEADERS` behaves differently, because its authentication headers are merged with `OTEL_EXPORTER_OTLP_HEADERS` instead of replacing them. With managed settings on the machine, Claude Code may remove developer-set per-signal credentials and endpoints at startup.

```bash
export OTEL_EXPORTER_OTLP_TRACES_PROTOCOL=http/protobuf
export OTEL_EXPORTER_OTLP_TRACES_ENDPOINT=http://localhost:4318/v1/traces
export OTEL_EXPORTER_OTLP_TRACES_HEADERS="Authorization=Bearer token"
```